**We've already settled on our own tooling and an agent harness we like. I assumed a product labeled "Powered by Claude" like Warp would make us give those up. Is that how it works?**

Not according to Warp's Claude Marketplace listing. It describes Warp as "an open platform for building and running cloud software factories," meaning groups of specialized agents that automate engineering work. The listing says teams define their factories as code, use any model or agent harness, and connect the tools and environments they already have. So although Warp carries the "Powered by Claude" label in the Agentic Infrastructure category, the listing presents the choice of model and harness as the team's own, and existing tooling as something Warp connects to.